Two recurring agents at a wine importer start no sessions, and the developer notices a difference: the schedule of one has been paused, while the other was saved without complaint and has never completed a start.

Both are scheduled deployments on a self-hosted Claude Managed Agents server, and both lack something that they depend on. The paused one used a vault that is now archived. When something a schedule uses is archived or missing, the server refuses the run and pauses the schedule. The other was created with the developer's sign-in and needs a colleague's subagent. When runs created that way need another person's subagent, skill, or memory store, the server saves the deployment but refuses every run.

With the server API key, list the runs that have errors and use each error to make the fix. Only the creator can unpause the paused deployment.